**Out of the box, are the Managed Agents Kubernetes sandboxes cut off from the internet? I assumed "sandbox" meant no outbound traffic.**

They aren't cut off. With the default network policies of the `cma-sandboxes` Helm chart, which gives each Claude Managed Agents (beta) session its own pod, a sandbox can reach the public IPv4 internet. The policies block three things: private address ranges, the cloud metadata server, and the addresses that you list in `egress.clusterCIDRs`.

```yaml
egress:
  clusterCIDRs:
    - 203.0.113.10/32     # your cluster's Kubernetes API endpoint
```

That excerpt adds one address to the blocked set. The open default matters because of prompt injection: an injected agent can send what it reads to any address that its sandbox is able to reach.